**Why can't my Claude app's eval report show cost or tell me which answers got cut off?**

The likely cause is that the runner isn't recording `model`, `usage` and `stop_reason` for each case. A report can't derive cost or flag truncation without those three fields.

Look at the entry point that the runner calls. A streaming proxy or wrapper may not surface these fields, which leaves the runner with nothing to record. The fix is a small additive change: include `model`, `usage` and `stop_reason` in the final event that the proxy or wrapper emits. Then have the runner store all three with every case's result.